**Odd one: a developer signs in to our Claude apps gateway successfully, and then every single request from that session comes back `431`. Why would sign-in work and everything after it fail?**

The request headers are too large, and the session token is the reason. Every request from a signed-in session carries that token in its `Authorization` header, and the token lists the developer's identity provider (IdP) groups. For a developer who belongs to many groups, the headers can total more than the Claude apps gateway accepts, so each request fails with `431`. Start by checking how many IdP groups this developer is in.